**`generatePKCE()` does not belong in the OAuth callback**

`generatePKCE()` is the helper in the Zoom plugin's PKCE (Proof Key for Code Exchange) guide, in Anthropic's knowledge-work-plugins repository, that creates a random `code_verifier` and its hashed `code_challenge`. Calling it again in the callback is a common mistake, because the new verifier will not match the original challenge. The callback must retrieve the verifier stored earlier.

```javascript
// ❌ WRONG: Generating new verifier on callback
app.get('/callback', async (req, res) => {
  const { code_challenge } = generatePKCE(); // New verifier!
});

// ✅ CORRECT: Retrieve stored verifier
app.get('/callback', async (req, res) => {
  const code_verifier = req.session.pkce_verifier; // Original verifier
});
```